"Automatically approve" (Auto) is the default permission mode in the Claude in Chrome Cowork side panel, the version of the panel that runs as a Claude Cowork session. In Auto, Claude keeps working while reviewing each action for safety. A user can switch to "Manually approve" or "Skip all approvals" from the drop-down menu on the chat input, and the side panel keeps that choice for future sessions.